**`"cache_control": {"type": "ephemeral"}` as a tool field (Claude Messages API, Python SDK)**

`"cache_control": {"type": "ephemeral"}` sits beside `name`, `description` and `input_schema` inside a tool definition. In a prompt caching request with several breakpoints, only the final tool carries it, and that single breakpoint caches every tool definition. Here the marker on `get_document` also covers `search_documents`:

```python
tools = [
    {
        "name": "search_documents",
        "description": "Search through the knowledge base",
        "input_schema": {
            "type": "object",
            "properties": {"query": {"type": "string"}},
            "required": ["query"],
        },
    },
    {
        "name": "get_document",
        "description": "Retrieve a specific document by ID",
        "input_schema": {
            "type": "object",
            "properties": {"doc_id": {"type": "string"}},
            "required": ["doc_id"],
        },
        "cache_control": {"type": "ephemeral"},
    },
]
```